# Code review: a Python service that exchanges session tokens

This service accepts the `CLAUDE_CODE_SESSION_ACCESS_TOKEN` JWT from Claude Code sessions in a self-hosted environment (public beta, Team and Enterprise plans) and issues internal credentials. `payload` is the claims dictionary that PyJWT's `jwt.decode` returned after verification.

```python
act = payload["act"]
assert act["attested_by"]
creator = act["email"]
audit = {"creator": creator}
```

**The `attested_by` check rejects good tokens.** `act.attested_by` is reserved for the upstream identity provider's attestation of the creating user. Expect it to be absent and remove the dependency.

**Email is the wrong key.** `act.email` exists only if an address was recorded when the session was created. Treat it as optional and read it only when you need an address.

**Use `act.sub`.** It holds `user:<id>`, the creating user's Anthropic user ID, or `agent:<id>` when your organization's service identity created the session.

**The audit record names only the creator.** Add `ccr:session_id` and `jti`, the unique token identifier, so that an action leads back to one specific session.

```python
act = payload.get("act") or {}
audit = {
    "creator": act.get("sub"),
    "email": act.get("email"),  # may be None
    "session_id": payload["ccr:session_id"],
    "jti": payload["jti"],
}
```

**One comment on the grant itself.** The change description says the issued credential copies every role the creator holds. Narrow it to read and write access on the resources that the session needs for coding tasks. Administrative capabilities that the creator has elsewhere should not pass to a coding session.